Savings of $202,000 came from one 257-object Oracle migration, according to Anthropic's case study of Caylent. The customer was a software asset management company, and the scoped effort stood at roughly 1,486 hours. About 268 hours were actually needed, which is an 82% cut. The tool that did the work was Caylent Accelerate, Caylent's agentic delivery system, which is built on the Claude Agent SDK.